When Anthropic has verified the identity of a plugin's developer, the Claude marketplace has a developer tier that reflects this, and it is called Verified. One plugin that holds this tier is PubMed, the MCP server listing for biomedical literature and research article search. A reader who sees Verified on the PubMed page therefore learns that Anthropic has verified the identity of its developer.